**Q: Omni plugin for Claude, dashboard downloads: just one tool for that, right?**

There are three. The Omni Analytics plugin for Claude lists `startDashboardDownload`, `checkDashboardDownload` and `fetchDashboardDownload`, in that order, among its 24 tools. Each name pairs a different verb (start, check, fetch) with `DashboardDownload`. In the tool list they come directly after `publishDraft` and before `listContextFiles`. Dashboards also feature in the plugin's description on the Claude marketplace, which says you can build new dashboards and custom apps, and that every workflow built in Claude draws on the same governed data.